**Q: I expect the deliverable from the dd-checklist skill to be an Excel file unless I ask for something else. Correct?**

Correct. The default output of `dd-checklist`, Anthropic's due diligence skill in the private-equity plugin of anthropics/financial-services, is an Excel workbook with tabs per workstream, such as Financial, Commercial and Legal.

Two more pieces come with it. One is a summary dashboard that shows % complete by workstream, outstanding items and red flags. The other is a weekly status update format for the deal team. Producing this output is the fifth and final step of the skill's workflow.